`group.actor.user_id` and `group.actor.email_address` identify the Claude Enterprise member behind a Usage and Cost Analytics API cost row when results are grouped by actor. Python SDK code reaches these fields through `cost_row.group.actor`, after confirming that the actor is not `None` and that its `type` is `"user_actor"`. Here `cost_rows` is the result of `client.beta.organization.analytics.cost.list` called with `group_by=["actor"]`:

```python
for cost_row in cost_rows:
    actor = cost_row.group.actor
    if actor is not None and actor.type == "user_actor":
        print(f"{actor.user_id}: {cost_row.cost.amount}")
```